**Q: First time using MCP with the Claude Agent SDK in Python! I added a server to `mcp_servers`, and Claude seems to know its tools exist, but it can't call them. What did I miss?**

The missing piece is permission. Registering a server makes its tools visible, but MCP tools require explicit permission before Claude can use them. Without it, Claude sees that the tools are available and is unable to call them.

Grant access with `allowed_tools` (`allowedTools` in TypeScript):

```python
options = ClaudeAgentOptions(
    mcp_servers={
        "claude-code-docs": {
            "type": "http",
            "url": "https://code.claude.com/docs/mcp",
        }
    },
    allowed_tools=["mcp__claude-code-docs__*"],
)
```

The `*` wildcard here permits every tool from the `claude-code-docs` server.